Since switching to a cheaper setting, a recruiting tool's assistant does exactly what recruiters type and stops there. Asked to reformat a résumé, it reformats the résumé and adds no suggestions. Replies arrive faster, but comparisons of several candidates against a job description sometimes seem thin.

Both effects trace to effort, the parameter that trades intelligence for lower token spend. Claude Opus 4.8 respects effort levels strictly, especially at the low end. At `low` and `medium`, it scopes its work to the request and doesn't go beyond it, which helps latency and cost. The risk appears when a moderately complex task runs at `low`, where the model may under-think. The developer can leave résumé reformatting at the lower level and raise effort for the candidate comparisons, moving to `high` or `xhigh` if the reasoning looks shallow.